A cloud architect is moving a Claude Fable 5.1 workload from Claude Platform to Microsoft Foundry to consolidate vendors. In the migration plan he has written that Anthropic's special data rules for the model will no longer apply once another company hosts it.

That line needs correcting. Claude Fable 5.1 is a Covered Model, a Claude model that Anthropic has designated for additional safeguards because of its capabilities, and Covered Model policies follow the model. Once a model is designated, they take effect on every surface where it is offered: the Claude apps, Claude Platform, and third-party cloud platforms such as Amazon Bedrock, Google Cloud Agent Platform, and Microsoft Foundry.

His plan should therefore carry the same defaults across the move, including retention of prompts and completions for at least 30 days and automated safety review of the retained data.